**I always understood advisors as a quality trick and orchestrators as a cost trick. For Claude, do these two patterns actually serve different goals?**

They share one goal. Executor-advisor and orchestrator-worker are both multimodel strategies, and a multimodel strategy on Claude Platform pairs a lower-cost model with a frontier model so that the lower rate applies to most tokens. The advisor pattern is therefore about billing just as the orchestrator pattern is.

What varies is the route to that result. In the first pattern, an executor escalates hard decisions to an advisor. In the second, an orchestrator delegates bulk work to lower-cost workers. When you pick between them, consider the shape of your workload: whether it has hard decisions to escalate or bulk work to delegate.